Olek inherited a project whose text files were written years ago in an old editor. When he works in it with Claude Code, a warning says that one file `can't be read properly until it's saved as UTF-8`. The file looks normal in his editor, so he considers retyping it from scratch.

Retyping isn't what the warning asks for. It concerns the file's encoding, the way its characters are stored, and Claude Code can't read the file properly until that encoding is UTF-8. The fix is a single action: save the file as UTF-8. Olek opens the file that the warning refers to, picks UTF-8 as the encoding in his editor, and saves it under the same name.